**The MCP server's two core tools in "Claude with Amazon Bedrock"**

The Model Context Protocol (MCP) server in the chatbot project of the Claude Academy course "Claude with Amazon Bedrock" implements two core tools. One tool reads document contents, and the other updates document contents. Together they give Claude the ability to read and edit the documents that users chat with through the project's command-line interface.